Where does the switch go? A developer building a translation agency's job tracker in Python has heard that Claude's function arguments can be forced to match a schema. One draft nests the setting inside the schema, and another passes it once for the whole request.

Neither is the right spot. In strict tool use on the Claude API, the `strict` flag belongs to an individual tool definition. It is a top-level property of that definition, sitting next to `name`, `description` and `input_schema`:

```python
{
    "name": "assign_translator",
    "description": "Assign a translator to a job",
    "strict": True,
    "input_schema": {
        "type": "object",
        "properties": {"job_id": {"type": "string"}},
        "required": ["job_id"],
        "additionalProperties": False,
    },
}
```

Because the flag is per tool, each of the tracker's functions that needs enforcement carries its own. With a supported model such as claude-opus-5-6, inputs match the schema when the stop reason is `tool_use`.